**`${file:/path}` in the Claude apps gateway's `gateway.yaml`**

`${file:/path}` resolves at boot to the trimmed contents of the file at that absolute path. It suits Kubernetes Secret volume mounts, Vault Agent and SOPS. The reference must be the field's entire value: unlike the environment-variable form `${VAR}`, the Claude apps gateway doesn't expand it inside a longer string. For that reason, a database password goes in `store.password` and isn't embedded in `postgres_url`.

```yaml
store:
  password: ${file:/etc/gateway/db-password}
```